**Reading a Claude Mythos 404 correctly**

The 404 `not_found_error` from Claude Mythos 5, 5.1 or 5.2 on the Claude API doesn't point to a single remedy. These are Covered Models, which require 30-day data retention unless the organization qualifies to use them with zero data retention, and the 404 reports a retention configuration that falls short. It can equally mean that the organization has no access to the model. Ask the account team to confirm access, and turn on retention only after that.